**Console versus back end: two places to manage linked customers, compared**

An app owner using linked billing in Claude Platform OAuth has two working surfaces once customers have linked: the Claude Console and the app's own back end. Managing customers means viewing their usage, unlinking or relinking them, and moving them to another organization or off their API key. All of it belongs to a Beta Service, prerelease software that can change and might not be suitable for production use.

| Need | Claude Console | Back end |
| --- | --- | --- |
| See link status | Visible only to members with the Admin role | Operator service account's access token from Workload Identity Federation |
| See usage | User profiles page | Admin API credential |
| End a link | **Unlink**, also Admin role only | Unlink endpoint with the service account's token, or `auth.claude.com` with the app's client authentication |

The federation rule that issues the service account's token must have the `workspace:developer` scope, which is the default. Client authentication here is a client assertion, a JWT made for the app's **Expected audience**.

In the Console, linked customers appear on the app's **Overview** tab and on the User profiles page at https://platform.claude.com/customers/user-profiles. A user profile is the record that the app owner created in its own organization to link a customer. The page gives **Requests**, **Tokens** and **Your spend** for each profile over the last 28 days, and clicking a profile opens its usage over 7, 28 or 90 days. Those figures refresh about hourly, and a request may take a few hours to appear.

Both surfaces describe the same three states in different words. **Linked** is `connected` in the API's `connection_status.type`, **Unlinked** is `disconnected`, and **Not linked** is `not_connected`. The last two differ by history: an unlinked profile had connections that ended, and a not-linked profile never had one to the app.